**Dynamic workflows (Claude Managed Agents, beta)**

Dynamic workflows let a Claude Managed Agents agent start a workflow run, which handles work with many pieces, such as hundreds of documents, better than a roster (the list of subagents it can delegate to). An agent whose work splits into independent pieces should have workflows as well as a roster, plus a `system` prompt line saying when to start a run. A Python SDK example:

```python
agent = client.beta.agents.create(
    name="Research assistant",
    model="claude-opus-5-6",
    system="When a request needs dozens of sources read, start a workflow run that reads them in parallel and combines the findings.",
    multiagent={"type": "multiagent_20261001",
                "subagents": {"type": "enabled", "predefined_agents": [{"type": "self"}]},
                "workflows": {"type": "enabled"}},
)
```